An older Opus model that still accepts work, yet comes with a suggestion to move to its successor, is what developers find under the ID `claude-opus-5-5`. That ID names Claude Opus 5.5. Anthropic recommends considering a migration to Claude Opus 5.6, the current member of the Opus line, and marks the 5.5 version with the status "Active (legacy)" on Claude Platform.